A state machine that advances each time a Claude Managed Agents webhook lands can end up wrong. It might mark a vault as archived because `vault.archived` came last, although `vault.deleted` had already been received and the vault no longer exists. Likewise, a session's idle notice can beat the notice that its outcome grader finished an iteration. Treat each delivery as a cue to fetch the resource and use what comes back, since these webhooks have no ordering guarantee.